**Worked example: seeding a synthetic eval set for a new Claude app**

A developer has built a recipe-scaling assistant on the Claude API and wants an eval, meaning a set of inputs, a way to run the app on them, and a way to grade the results. The app has not launched, so it has no production logs.

The next question is whether any complaints exist. Cases that someone reported as going wrong are often the most valuable inputs, so it is worth asking about a channel or tracker where bug reports or tickets gather. This project has none yet.

Hand-written examples come next. Asked for five to ten off the top of her head, the developer writes six, and four of them concern unusual unit conversions that she debugged recently. The skew is typical, since recalled examples favor what is salient over what is frequent. The six are kept as a seed, and the set needs more cases.

The remaining cases will be synthesized from the system prompt, tool descriptions, docs and tests. This is the lowest-fidelity source, and the developer is told that plainly. Synthesis needs two things first: three to five real examples, and one sentence on what makes a case hard in the domain. She supplies examples from her seed and writes, "A case is hard when an ingredient does not scale in proportion to the serving count."

New cases are then generated as variations of her examples, guided by that sentence. Inventing them from the prompt alone would have produced a simplistic set, and steering it afterwards would have cost her more than writing the cases herself.